**Making a new write-up look like the team's others**

Priya has just joined a company as its privacy program manager. The product group is building a new feature, and she has been asked to write up its privacy effects in the shape the team always uses, which she has not yet learned.

The `pia-generation` skill, part of the privacy-legal plugin in Anthropic's GitHub repository anthropics/claude-for-legal, is written for this job. It generates a Privacy Impact Assessment (PIA) for a new feature, product or processing activity in the team's house format. That format comes from the seed PIA, an assessment the team is happy with, which the plugin reads during its cold-start interview on first run. The skill reuses the learned structure so that the result resembles the team's other PIAs. Like every output of the plugin, it is a draft for attorney review.